**Q: We're hitting rate limits on the Claude Tag API. If I create a second key for our bulk job, does it get its own quota?**

It doesn't. The Claude Tag API (beta, Claude Enterprise organizations only) gives each organization two budgets, and all of the organization's keys share both. Each allows a burst and then refills at a steady rate:

| Budget | Covers | Burst | Refill |
| --- | --- | --- | --- |
| Reads | Every `GET` | 120 | 2 per second |
| Changes | Every `POST` and `DELETE` | 60 | 1 per second |

Reaching either limit returns `429 Too Many Requests`. Both budgets are separate from your organization's other Admin API limits. After a `429`, wait the number of seconds in the `retry-after` header before resending.